"Use Claude wherever you work" is the third group of lessons in the Claude Academy course "Introduction to Claude Cowork". It has two lessons, "Claude in Chrome" and "Claude for Microsoft 365", listed in that order. The group comes after "Make Claude Cowork yours" and before "Sharing and safety in Claude Cowork" in the course outline at academy.claude.com.